A photography studio hosts its upload checker on an office connection with limited bandwidth. When big attachments to Claude start timing out, the developer asks the administrator to raise the limit above its default.

For Inference hooks, available only to Claude Enterprise organizations, uploads reach the AI security server as file frames when file checks are on. File frames have their own setting, **File verdict timeout (ms)**, separate from the timeout for prompts and tool call frames. It accepts 1 to 10,000ms and defaults to 10,000ms, so an untouched setting is already at its ceiling.

That clock runs while the frame is being sent, which explains how a large frame on a slow link times out even when scanning is quick. The studio has to shorten the transfer or the scan. Each timeout is a webhook failure, and failure handling decides whether that file is blocked or proceeds uninspected.